Market stall licences arrive at a food truck collective as PDFs of two kinds: some have boxes that accept typed input, others are flat pages. The developer's workaround is to ask members which kind they have, and members often don't know.

An Agent Skill, a set of instruction files for Claude that can bundle executable scripts, can let a script's result choose the next step. In Anthropic's PDF example, the instruction file `pdf/forms.md` tells Claude that filling out a form begins with checking whether the PDF has fillable form fields. Claude runs this command from that file's directory:

```bash
python scripts/check_fillable_fields <file.pdf>
```

Depending on the result, Claude goes to either the "Fillable fields" or the "Non-fillable fields" instructions and follows them. The collective's developer writes both sets of instructions and stops asking members.